**How would I separate people who signed up for a Claude Academy course and never began from those partway through? And how far along are they?**

The first split comes from `status.type` on each enrollment that the Admin API lists. `enrolled` means the member hasn't started a lesson or taken a quiz on Claude Academy. `in_progress` means they started a lesson or took a quiz. A third unfinished status, `withdrawn`, means the member withdrew from the course, so keep it out of both groups. Anthropic can add statuses, and an unrecognized one counts as not completed.

How far along they are isn't available. An enrollment doesn't include progress through lessons, scores, quiz attempts or time spent.